# Questions and answers: how Claude Code adapts to its environment

**Which shell does Claude prefer on Windows?**
That depends on whether the PowerShell tool is enabled. Claude Code 2.1.126 (May 1, 2026) changed the behavior so that, with the tool enabled, Claude treated PowerShell as the primary shell. Earlier versions had defaulted to Bash.

**Does PowerShell 7 have to be on PATH to be found?**
Not since 2.1.126. That release added detection on Windows for three kinds of install: the Microsoft Store, an MSI without PATH, and a .NET global tool.

**What does `/terminal-setup` do for iTerm2 users who want `/copy`?**
Version 2.1.121 (April 28, 2026) made the command switch on the iTerm2 setting named "Applications in terminal may access clipboard". With that setting enabled, `/copy` worked, and it also worked from tmux.

**Is `CLAUDE_CODE_FORK_SUBAGENT=1` limited to interactive sessions?**
No. Version 2.1.121 made the environment variable work in non-interactive sessions too. The term covers two cases, the SDK and `claude -p`:

```bash
CLAUDE_CODE_FORK_SUBAGENT=1 claude -p "Summarize the failing tests"
```

**Which version covers all of these changes?**
The iTerm2 and non-interactive changes came in 2.1.121, and the two Windows changes came in 2.1.126, which is the later release. A machine at 2.1.122 would have received the first pair but not the second. Run `claude --version` to check an installation.